**Worked example: a living room request with the Interior Design AI plugin**

Suppose a person has added Interior Design AI, a plugin from the Claude marketplace, and writes to Claude: "I need a finished top-down plan for my living room, with a sofa, two chairs and a bookshelf." The steps below map that request onto what the plugin's listing describes.

1. **The request matches the skill.** The plugin includes one skill, `room-plan-composition-megascenes`, whose description opens with its condition: "Use when the person wants a finished top-down room plan." The living room message asks for exactly that.

2. **The skill names the tool.** Its instruction to Claude is to "create the finished file with MegaScenes." The plugin's other component is a connector called Interior Design AI Megascenes, which connects to megascenes.com.

3. **The brief becomes a plan.** The message serves as the room brief, the description from which the plan is made. Interior Design AI presents itself as a room plan studio that turns such a brief into a finished furniture plan viewed from above, with a style palette. According to its listing, the plugin composes room plans without a generative media model.

4. **The person gets a link.** The plan is saved in the person's MegaScenes library, and the skill's last instruction is for Claude to give the person the file link.